**A missing safety value means unknown**

When a downtime record reaches the production report with no safety value filled in, the Claude for Manufacturing plugin does not read that gap as false. The absence counts as unknown. The field in question is `safety_flagged`, and it is required on every record passed from the `breakdown-diagnosis` skill to the `daily-production-report` skill. The rule comes from breakdown-to-next-report, the skill that chains those two so that a breakdown diagnosis lands in the next morning's report.